**Can someone walk me through the token flow from an AKS pod to Claude? I keep seeing "two-hop."**

With Entra Workload Identity on Azure Kubernetes Service, a pod trades tokens twice before it calls the Claude API.

1. **Hop one, to Microsoft Entra.** Kubernetes projects a service account token into the pod, in the file at `AZURE_FEDERATED_TOKEN_FILE`. The pod sends it to Entra's token endpoint as a federated `client_credentials` assertion and receives an Entra access token.
2. **Hop two, to Anthropic.** The pod exchanges that Entra access token at `POST /v1/oauth/token` for an Anthropic access token and calls Claude with it.

The first hop exists because the projected token is signed by the cluster's OIDC issuer, not by Entra, and this setup registers your Entra tenant as the issuer with Anthropic.